Exporting the server log should be a deliberate choice on self-hosted Claude Managed Agents 0.20.0, since its lines can identify people. The log reaches your OpenTelemetry collector when the exporter value is `otlp`. The server also starts with `console` or `none`, and any other value prevents startup. Release 0.18.0 ignored the setting, so an existing value may have gone unnoticed. If you don't want log export, unset `OTEL_LOGS_EXPORTER`.